Managed Agents support in the Anthropic SDKs is in beta. It covers these Claude API paths, along with related resources:

```
/v1/agents
/v1/sessions
/v1/environments
```

To locate the bindings in an SDK's repository, search for `BetaManagedAgents`, `beta.agents`, `beta.sessions`, or whatever the equivalent namespace is in that SDK's language.